Removing a realm role from an agent's user does not make Keycloak withhold a token: the self-hosted Claude Managed Agents agent receives one anyway. The audience check and the scope check are the sole things that block it. For this reason, realm setup isn't finished with Keycloak configuration alone, and it includes asking the MCP server's owner to set up the MCP server.